A fund administrator notices that two systems report exactly the same number of tokens, yet the dollar columns disagree. She suspects the gap comes from pricing rather than missing coins.

The tres-asset-balance-validation skill in the TRES Finance plugin for Claude Code is written to prevent that confusion, and it flags the rule as critical. When comparing TRES Finance balances with DeBank, the skill tells Claude to use a single price source, DeBank's token price, for the fiat values in both the TRES column and the DeBank column. Matching amounts then give a fiat delta of $0, and the fiat delta shown next to the delta % represents the actual USD value of the amount discrepancy. The skill warns against using TRES `fiatValue` for the TRES column and DeBank's price for the DeBank column, since that creates misleading fiat deltas when the two use different token prices.